**Attachment `ref` in claude-api skill eval results: absolute path, or relative to what?**

Relative to the flow root, meaning the eval's directory, `.claude/hillclimb/<flow>/`. An attachment is the entry that points an eval result at an artifact file, and `ref` is its path. A PDF kept under the `baseline` variant directory is referenced like this:

```json
{"kind":"pdf","ref":"baseline/inputs/case_3.pdf","alt":"source doc"}
```

The rule is the same for both report builders. The full viewer, `build-report.mjs`, renders the artifact from the attachment. The lite builder, `build-report-lite.mjs`, renders nothing and links the trace file, so a reader opens the `ref` path by hand. Keep every `ref` relative to the flow root either way.